`_legacy_response` and `LegacyAPIResponse` are the strings that find imports and type annotations of a class removed in version 1.x of the `anthropic` Python SDK. Any such import or annotation must change when a project upgrades from 0.x. A related search covers `with_raw_response`, which marks raw-response call sites, and each of those needs review in the same upgrade.

```
rg -n -F LegacyAPIResponse
rg -n -F _legacy_response
rg -n -F with_raw_response
```